**Q: Is there a single Claude Code setting that stops people from adding their own skills, agents, hooks and MCP servers in personal or repo config?**

There is: `strictPluginOnlyCustomization`. It blocks skills, agents, hooks and MCP servers from user and project sources. Setting it to `true` locks all four:

```json
{
  "strictPluginOnlyCustomization": true
}
```

It isn't all or nothing. If you want to lock only some of the four, give the key an array that names which ones to lock instead of `true`.

Deploy it through your organization's managed settings. Claude Code reads this key only from a managed source, so adding it to a user or project settings file has no effect.